**Our Linked billing app is live and I need to swap the logo and update a redirect URI. Will that send it into review? We have invoiced billing.**

It won't. For an organization with invoiced billing, where Anthropic invoices API usage and no prepaid credits are bought, a change to a live Linked billing app just saves. The redirect URI edit saves when you click **Save changes**. The logo saves when you upload or remove it. Neither action is followed by a domain check, a confirmation, or a review.

Because the Claude Console won't ask you to confirm, check the new redirect URI and the logo file before you act. Organizations without invoiced billing see different behavior in the Claude Platform OAuth beta: changing a live app's redirect URI sends the app to review.